**Avoid double-counting credit outcomes in streamed retries**

A metrics job that tallies fallback credit (beta) results from Claude streams will count each retry twice if it records every occurrence, because the outcome arrives in `message_start` and again in the last `message_delta`. One record per response is enough, as the outcome covers that single response. The job should also expect served-without-credit results in `strict` mode and not just in `best_effort`: `not_enabled` and `reprice_unavailable` occur in either and leave nothing to fix. The object holding this outcome is `usage.fallback_credit`, available with `fallback-credit-2026-07-01`.